**Finding your tunnel domain after installing MCP Tunnels with Helm**

Configuring private MCP servers in Claude requires the domain assigned to your tunnel. For MCP Tunnels, currently in private beta, installed on Kubernetes through Helm, that domain ends up in a Secret: the setup Job that runs with the install stores it. To print it in readable form, query the Secret with `kubectl` and pipe the result through `base64 -d`:

```shell
kubectl get secret mcp-tunnel -n mcp-tunnel \
-o jsonpath='{.data.tunnel-domain}' | base64 -d
```

Here both the Secret and the namespace are called `mcp-tunnel`, and the field is `tunnel-domain`.